**Odd one: `claude --verbose remote-control` starts fine for me, yet another global flag in the same spot gets refused. What's the rule?**

Global flags before the `remote-control` verb never reach the sessions Remote Control starts, and Claude Code reacts according to whether dropping the flag is harmless. Flags it knows are harmless, such as `--verbose`, `--model`, or a `--session-id` or `--plugin-dir` injected by a wrapper, are ignored and Remote Control starts. So your `--verbose` was accepted but did nothing.

Flags that would restrict or configure the sessions, like `--settings`, cause a refusal. So does any global flag that Claude Code doesn't yet recognize as harmless. A flag added in a newer release can therefore trigger the refusal until a later release marks it harmless. If that happens, remove it from before the verb.